Total cash needed, maximum allowable offer, net operating income (NOI), cash-on-cash return on investment (ROI), cap rate and monthly cash flow are the headline figures an investor can get back when underwriting a real estate deal in Claude. They are the output of the deal calculators in BiggerPockets, a plugin in the Claude marketplace. Those calculators match the ones on BiggerPockets.com and are limited to users with an active free Pro trial or BiggerPockets Pro.